Renewal pods that stay on Argo CD are the only acceptable remains when you check Kubernetes after removing a Claude Enterprise MCP tunnel install. No other pod or Secret of that install should appear in this output:

```bash
kubectl -n mcp-tunnel get pods,secrets
```

An object that persists under Argo CD needs a finalizer taken off, which `kubectl edit` can do. The finalizer's name is `argocd.argoproj.io/hook-finalizer`.